The Binder Gauntlet design brief, from Anthropic's binder design skill, names the files Claude should write: `designs.csv` with one row per design, one model file per design under `models/`, `report.md`, the gauntlet's `dossier.md` with its per-design CSV, and scripts with their logs under `jobs/`. It asks for candidates to be batched so that each tool run loads a model once. It closes with this request:

```
Save a first complete version of designs.csv, models/ and report.md early and keep them
current, so that if anything stops the session I still have a usable panel.
```